**We already have a commitment with Anthropic. Am I right that linked billing in Mintlify lets us draw on it, but that it won't cover a Mintlify subscription?**

You have it right. With Mintlify's linked billing (beta), Anthropic bills you for your Claude usage in Mintlify, and you can pay with an existing Anthropic commitment or pay as you go. Any subscription Mintlify charges is billed separately. Two other limits apply. Some credits can't be used, and linking is available if Anthropic bills your Claude Platform organization directly, since that is the organization you link in Mintlify.